# Decision Guide: Does the Task Justify Multiple Agents?

A multi-agent system splits work across several LLM instances with separate contexts. This guide follows the criteria in Anthropic's January 23, 2026 article "Building multi-agent systems: When and how to use them", which Anthropic drew from building such systems and working with teams deploying them in production.

**Start from the cost.** In Anthropic's testing, multi-agent implementations typically used 3-10x more tokens than single-agent approaches for equivalent tasks. Anthropic advises reserving them for cases where clear benefits justify the additional cost.

**Check 1: Is context pollution degrading performance?** Pollution means that information from one subtask builds up in an agent's context although later subtasks do not need it. Isolating the subtask in a subagent is most effective in these conditions:

- The subtask generates more than 1000 tokens, most of them irrelevant to the main task.
- The subtask is well-defined, with clear criteria for what to extract.
- The operation is a lookup or retrieval whose results need filtering before use.

**Check 2: Can tasks run in parallel?** Agents working side by side explore a larger search space than one agent can cover, which Anthropic found particularly valuable for search and research. The design breaks a question into independent facets, runs subagents concurrently and synthesizes their results.

**Check 3: Would specialization improve tool selection or task focus?** This applies when specialized tools and prompts would conflict inside one agent.

**If none applies,** stay with one agent. These are the three situations where Anthropic saw multiple agents consistently outperform a single agent, and outside them coordination costs typically exceed the benefits.

**If one applies,** a multi-agent design may pay off. Anthropic notes that managed infrastructure, namely multiagent orchestration in Claude Managed Agents, can also handle this for developers.